**Q: If Claude gets an answer from Legora, can I check where it came from? I'm guessing there are links back to the sources.**

Yes, that guess is correct. With the Legora plugin from the Claude marketplace, Claude can put a question to Legora and receive a grounded text answer. That answer comes with links pointing back to Legora, and the plugin's listing names three uses for them: citations, source review and auditability. So after Claude relays a response to a legal question, you can follow the links into Legora to see what was cited and review the underlying material. The answer itself arrives as text, and the links are the route for checking it.